Quoting a client for an appliance-repair chatbot, a freelancer compares Claude models by input price alone and concludes that Claude Fable 5.2 costs twice as much as Claude Opus 5.6 on input. Most of the bot's input, though, is one service manual reused on every call.

Reused content served through prompt caching is billed as a cache read, and that rate varies by model. The general rate is 10% of the base input price. Claude Opus 5.6, Claude Opus 5.5, Claude Sonnet 5.6, and Claude Sonnet 5.5 charge 5%. Claude Fable 5.2, Claude Mythos 5.2, Claude Fable 5.1, and Claude Mythos 5.1 charge 2.5%.

Applied to her comparison, 2.5% of Claude Fable 5.2's $8 and 5% of Claude Opus 5.6's $4 both equal $0.20 per million tokens, while Claude Sonnet 5.5 reads cost $0.10.